Who ran the tests behind Claude Platform's published cost-versus-quality numbers, and at what prices? By default, Anthropic ran them itself, internally, and priced them in USD using whichever list prices applied on the day of the run. Both defaults have exceptions: a benchmark's reference entry may name a different origin, and a note may name different pricing. These conventions govern the measurements in Anthropic's Claude Platform guide titled "Optimizing for cost and intelligence."